monday, the AI workspace in the Claude Marketplace, runs its AI on material the customer already owns, according to its listing. Four kinds of material are named: docs, boards, meetings and data. The listing also leaves three decisions with the customer, namely what AI can access, what it can sign off on and what it can spend.